Book clubs subscribe to a newsletter whose monthly picks come from Claude as structured output, a reply that follows a defined shape, here a Java class called `BookList`. The developer streams the reply, glues the text together, and runs it through a hand-written parser to get the object.

Neither the gluing nor the parser is needed with the Anthropic Java SDK. `MessageAccumulator` builds the final message from the stream events, and its `message` method accepts a class:

```java
accumulator.message(BookList.class)
```

That call gives the typed message once streaming has finished. Setup matches any accumulated stream: get the instance from `MessageAccumulator.create()`, hand each event to `accumulate`, and read the stream to its end. With `client.beta().messages()`, the accumulator class is `BetaMessageAccumulator`.